**Q: In the claude-quickstarts docker-memory demo, are the memory files already there when the agent starts working, and what happens to them afterwards?**

They are in place first. In the docker-memory self-hosted sandbox demo of the anthropics/claude-quickstarts repository, each session runs in its own Docker container, and inside it the Python SDK's `EnvironmentWorker` handles the memory store attached to the session. The worker downloads the store to `/mnt/memory/<store-slug>` before any of the session's tools run, so the agent's first tool call already sees the memories. On teardown, the worker removes that directory. The local folder is a working copy, and the server keeps the memories themselves, which is why the containers in this demo are disposable.